The model list for Claude Managed Agents outcomes (beta), in which an agent revises an artifact against a rubric, covers six 4.x-generation models: `claude-opus-4-8`, `claude-opus-4-7`, `claude-opus-4-6`, `claude-opus-4-5-20251101`, `claude-sonnet-4-6` and `claude-haiku-4-5-20251001`. Fourteen more models are supported as well: `claude-fable-5-2`, `claude-fable-5-1`, `claude-fable-5`, `claude-mythos-5-2`, `claude-mythos-5-1`, `claude-mythos-5`, `claude-mythos-preview`, `claude-opus-5-6`, `claude-opus-5-5`, `claude-opus-5`, `claude-sonnet-5-6`, `claude-sonnet-5-5`, `claude-sonnet-5` and `claude-haiku-5-5`.